**Why would anyone type `! ant models list` in Claude Code before asking Claude to run `ant` commands? A colleague does it and couldn't explain it.**

It protects an OAuth login made with `ant auth login`. That login holds a short-lived token. When Claude Code's Bash sandbox is on, a sandboxed call to Anthropic's `ant` CLI can't save a renewed token, and you may then have to sign in again. The `!` prefix runs a command outside the sandbox, where that limit doesn't apply:

```
! ant models list
```

The step is needed once the `expires` time shown by `ant auth status` has passed. At that point, type the command yourself first, then let the sandboxed `ant` calls proceed.